**`e.isReadOnly` in a `tool.check` hook**

`e.isReadOnly` is a field on the event that a Claude Code mod's `tool.check` hook receives, and it requires Claude Code v2.1.304 or later. It is `true` when the tool reports the call as read-only; otherwise the field is absent, not `false`. Because the value is the tool's own report, a hook shouldn't approve a call on it alone. WebFetch and Agent calls report as read-only, yet WebFetch requests a URL and Agent starts a subagent that runs its own tools.